**How Claude Code engineers use artifacts across rollout, design, and review**

Engineers on the Claude Code team ask Claude for artifacts at several points in their work, according to Kevin Martin's article on the team's practice. Three of the four cases below were short-lived, which the team calls ephemeral, and one is maintained continuously, which it calls living.

One engineer wanted to see where time goes when products roll out, so Claude built a timeline artifact. A few bars ran much longer than others and prompted a hypothesis. Asked to check it, Claude found that it was false. That check brought the artifact's single refresh, and it received no others.

In a second case, an engineer faced many open design choices before a build and had Claude gather all the decisions on one artifact. Every entry carried Claude's recommendation with supporting evidence, along with an example, a diagram, and a description. The engineer sent in their picks the following morning, overruling Claude on a couple, and Claude began building in the repo. The format survived as a skill that the engineer had Claude save for reruns.

Review produces both kinds of artifact. A review brief, which the team sometimes has Claude build, walks a reviewer with often little or no context through a posted batch of changes from first principles. It is thrown away after the batch merges. A personal review queue lasts: an engineer who handles a lot of critical changes keeps an artifact listing each change awaiting their review, with before-and-after states that include small videos of the UX flows. Claude updates it through scheduled tasks (formerly routines, in research preview).